Running a tool on the host side of the Slack × Claude Managed Agents bridge (anthropics/claude-quickstarts) goes through the events `agent.custom_tool_use` and `user.custom_tool_result`, and the quickstart calls this extension custom tools. A different goal, having the agent iterate in a loop graded against a rubric, is reached by replacing the usual `user.message` event with `user.define_outcome`. The quickstart names that second extension outcomes.